Looking up Airwallex account information from Claude matches a set of tools that start with `get_` or `list_`. Balances go with `get_account_balances`, account details with `get_account_details`, the history of balances with `list_balance_history`, and a foreign exchange rate with `get_fx_rate`. On the billing side, `list_billing_coupons` and `list_billing_customers` are named for listing coupons and customers. The Airwallex plugin in the Claude marketplace lists all six.